**If my Safety Case response file is malformed I'll get an error or a notice explaining it, won't I? And can I revise our verdict later?**

Don't count on either. In Enterprise Frontier Safeguards (beta), Anthropic doesn't tell you when a response file (the JSON reporting your findings on a Safety Case) is invalid. Check it against the validity rules yourself, including a file name matching `case_id`, all four required fields, no unlisted fields, and no byte order mark.

Revisions have a cutoff. Anthropic counts the first valid response that it reads, and from then on the response can't be changed. Before that read, you're free to replace the file. If the Safety Case's `status.type` is still `open` a day after you wrote your file, recheck the file and replace it.